A sales operations analyst has a company record open and wants to see which people are linked to it, then attach a newly hired buyer. The HubSpot plugin in Anthropic's claude-tag-plugins repository, which connects @claude to HubSpot, documents this in its API reference under the v4 associations endpoints. An association is a link between two CRM records.

Reading the links comes first. This call returns the associated record IDs and their types, and it accepts `limit` and `after`:

```
GET /crm/v4/objects/{from}/{id}/associations/{to}
```

Creating a link uses `PUT`, with a body that names the category and the type of the association:

```
PUT /crm/v4/objects/{from}/{fromId}/associations/{to}/{toId}
[{associationCategory, associationTypeId}]
```

The `PUT` call is idempotent. If the analyst's script is interrupted and sends the same request again, the outcome matches sending it once.